An engineering director at a furniture retailer hears two camps argue: one wants a bigger model for the store assistant, the other wants it to think less and answer faster. She needs a way to decide.

Anthropic's commerce agents guide (September 2, 2026) treats model size and the effort setting as the same tradeoff, intelligence against latency and cost, and says both should be chosen by measurement.

She first picks her metric and her floor. That means the quality metrics the business runs on (task completion, answer relevance, grounded accuracy), the eval score she won't go below, and her p50 and p99 latency and cost budgets, covering median and 99th-percentile cases. Then comes the sweep: running the entire eval suite across every model and effort level under consideration. If the retailer has production traffic, she weights the results by its real query mix.